Kepler's skills are recurring, customizable components that the startup built for the most common workflows in its financial research pipeline. One example is enterprise value calculation across complex capital structures, which handles preferred shares, convertibles and minority interests. Another is segment revenue waterfall reconciliation across reporting period changes. The skills coordinate between deterministic and nondeterministic stages, and they are idempotent by design, meaning that the same input will always generate the same output.